A study-help app shows Claude's explanations as they arrive and then saves each finished reply to the student's history. Its Java developer has been gluing fragments together in a `StringBuilder`, which yields only a string. The rest of the code expects the same kind of object that an ordinary, non-streaming call returns.

`MessageAccumulator`, a helper in the Anthropic Java SDK at `com.anthropic.helpers.MessageAccumulator`, replaces that workaround. It records the stream's events as they are processed and accumulates a `Message` similar to what the non-streaming API would have returned. Using it takes three steps: `MessageAccumulator.create()` makes one, `accumulate(event)` feeds it each event, and `message()` gives the result after the stream is consumed.

```java
MessageAccumulator messageAccumulator = MessageAccumulator.create();

client.async().messages()
    .createStreaming(createParams)
    .subscribe(event -> messageAccumulator.accumulate(event))
    .onCompleteFuture()
    .join();

Message message = messageAccumulator.message();
```

It works with synchronous streams as well as asynchronous ones.